An events coordinator named Hana wants Claude to find a time when five vendors and colleagues can talk. She opens the Claude pane in Outlook for the first time and meets a setup screen that says "Connect your mailbox".

This screen in Claude for Outlook means that Claude has not yet connected to her mailbox, which it uses for search, triage, and calendar work. Hana selects "Connect mailbox" and follows the steps that Microsoft shows her.

Microsoft may tell her that an admin must approve. In that case she selects "Copy link for your admin" and sends the link to her Microsoft 365 administrator. The administrator then grants Microsoft Graph consent, the one-time approval that lets the add-in read mail and calendar data for the organization. Until the connection works, triage, search, and free/busy lookups stay off.